**`stream=True` in the Python SDK**

`stream=True` is the argument that enables basic streaming on a `messages.create` call in the Python SDK for Claude. With it set, the call returns a stream that can be iterated, yielding events as Claude generates the response. In the example, `client` is the SDK client, `model` is the chosen Claude model, and `messages` is the conversation list.

```python
stream = client.messages.create(
    model=model,
    max_tokens=1000,
    messages=messages,
    stream=True
)

for event in stream:
    print(event)
```

The loop prints every event, including those that carry no text.